**Retrying a tag write whose outcome is unclear**

Sometimes a request to change a Claude project's tags ends in a state where the changes might or might not have been applied. Sending the same write again is the safe way to handle it. The status code that signals this case is `503`, returned by Update Project Tags (`POST /v1/organizations/apps/projects/{claude_project_id}/tags`) in the beta Admin API for eligible Claude Enterprise organizations. Client code shouldn't treat that status as meaning the tags are unchanged.